**Claude Code 2.1.321 by the numbers**

This reference gathers figures from Claude Code 2.1.321 and the conditions attached to each.

**1M.** The context window of Claude Fable 5.2 (`claude-fable-5-2`), the model this release added and set as the default Fable model.

**$8/$40 per Mtok.** The price of Claude Fable 5.2, where Mtok stands for a million tokens.

**$0.20/Mtok.** The cache read price for Claude Fable 5.2. At that rate, five million tokens of cache reads on this model come to $1. The figure belongs to Fable 5.2, and cache read prices differ by model.

**1,000 characters.** The command length above which background command notifications and TaskStop results are shortened. Past that length, Claude is shown just the beginning and the end of the command, which saves context.

**20, up from 10.** The count of messages a session in Claude Desktop's Code tab may send to the user's other sessions. After that many, it waits for the user to type again.

**0, changed from 1.** The exit code of an on-demand self-hosted runner when the server refuses it as not needed. This covers a session that has ended or is paused and a work order that has been superseded.